Specific tool names are one of the recommended practices for tool use with the Claude API. The standard comparison sets `weather` against `get_current_weather`, and the second wins. The short form gives only a subject, while the longer form adds an action (get) and a scope (current). In a tool definition the choice appears in the `name` field:

```json
{
  "name": "get_current_weather",
  "description": "Get current weather for a location",
  "input_schema": {
    "type": "object",
    "properties": {"location": {"type": "string", "description": "City and state"}},
    "required": ["location"]
  }
}
```